A quality manager at a packaging plant finishes an investigation and expects the page of open corrective actions to refresh. Instead the reply says the page was not updated, and she asks whether her findings were damaged too.

They were not. In Anthropic's Claude for Manufacturing plugin, the `root-cause-capa` skill updates a Quality page called the Quality Register. When the `Artifact` or `ArtifactData` tools are unavailable, the investigation and the 8D, the eight-discipline corrective action report, are unaffected.

Only the page falls back. It is offered in the conversation, showing the current nonconformance report (NCR) only, with the message "The Quality Register was not updated". She should therefore not take that view as the full list of open actions. The skill reports the register as updated only when the publish returned a URL in that run.